**Answering questions from a long handbook**

Priya runs operations at a logistics firm. She wants staff to ask questions about a long company handbook, and her current habit is to hunt for the right passage by hand and paste it into a prompt. She needs a program that finds the passage itself.

The technique for this is RAG (Retrieval-Augmented Generation), which fetches relevant text and gives it to a language model as context. The Claude Academy course "Claude with Amazon Bedrock" implements RAG in five steps:

1. Chunk the text by section.
2. Generate an embedding, a numerical vector representation, for each chunk.
3. Store the embeddings in a vector database.
4. Generate an embedding for the user's query.
5. Search the vector database and retrieve the relevant chunks.

These five steps make up the core workflow. Additional optimizations can improve performance in real-world scenarios.